Some coding rules are strict requirements and others are only advisory, and a developer needs to know which kind each one is. In the Qodo plugin for Claude Code, severity levels supply that information. A retrieved rule is marked as error, warning, or recommendation. These labels accompany the standards returned by `qodo-get-rules`, the plugin's skill for fetching the coding rules relevant to a task.